Looping on retries after a Canva quota error leaves the business owner blocked. The alternative hands the decision back: generation halts, the work completed so far is surfaced, and the owner picks among reducing to one candidate design per row, waiting an hour, or going ahead to captions using what exists. Claude follows this recovery procedure, for quota hits that happen despite budgeting, under Anthropic's social-content-engine skill in the small-business plugin.